A community radio station uses an AI agent to write short intros for its shows. For a single pledge-drive broadcast, the producer wants different instructions. The Java developer's idea is to edit the shared agent in the morning and put it back at night, or else to make a throwaway copy.

Claude Managed Agents, available in Java under `client.beta()`, covers this at the session level. A session's `agent` field has a form called `agent_with_overrides`, which lets that session replace the agent's model, system prompt or tools. The change applies to that one session only.

The developer therefore starts the pledge-drive session with `agent_with_overrides` and the special system prompt. Sessions created the normal way, with `.agent(agent.id())`, use what is set on the agent. The override form does not remove the need for an agent: one must already have been created.